In a shared spreadsheet, a hotel group's engineer has been hand-logging each edit to the concierge assistant: a number and a date per row. Several rows are missing because colleagues forgot to fill them in.

Claude Managed Agents (in beta, with the `managed-agents-2026-04-01` header) keeps this record itself. An agent is a versioned configuration of model, system prompt, tools, MCP servers and skills, and an update that changes it generates a new version. The list-versions operation returns the full history, and each entry has a `version` and an `updated_at` timestamp. Results come back paginated, but the SDK can fetch every page, so an ordinary Python `for` loop covers the entire history with no paging code:

```python
for version in client.beta.agents.versions.list(agent.id):
    print(f"Version {version.version}: {version.updated_at.isoformat()}")
```

That output replaces both columns of the spreadsheet.